Not every error instruction should be followed while you undo an upgrade of self-hosted Claude Managed Agents. If a message says to delete a credential used for workload authorization grants, the beta feature that gets agents OAuth access tokens for protected MCP servers, check whether it is among those whose API record you saved beforehand. Any such `wag` credential must remain in place despite the error, and its vault must remain too.